**Installing an exact version without waiting in Claude Science**

Asking Claude to install an exact version without waiting is the way around the seven-day wait in Claude Science (beta). Some of its Python installs skip PyPI releases less than seven days old in case a release was hijacked. The request names the exact version of the package that you want and tells Claude not to wait. Make it only if you trust the release, since the wait exists as protection against hijacked ones.